`user.interrupt` doubles as a retry trigger for Claude Managed Agents (beta) sessions on a self-hosted environment. When the worker fails the work item it claimed, for example because of a memory-store mount error, the session sits `idle`. Sending the interrupt re-queues that work, and the next worker claim retries it. In the Python SDK:

```python
client.beta.sessions.events.send(session.id, events=[{"type": "user.interrupt"}])
```